The Anthropic account team is the contact for an organization that has no data retention exemption covering the Cyber Verification Program and wants to discuss its options. A data retention exemption is Anthropic's authorization to use Claude Fable or Claude Mythos models under Legacy ZDR. Organizations with no account team contact the Anthropic sales team at https://claude.com/contact-sales.